**How to prepare for Claude Code, Level 2**

Anthropic's "Claude Code, Level 2: From One Change to Whole Projects" is a free virtual workshop that lasts 90 minutes and is held on multiple dates under the tagline "Delegate the project, not the task." Setup happens before the session, so that you are ready to build from the first minute.

1. **Check your background.** You should be comfortable with the material of the Level 1 workshop: CLAUDE.md, plan mode, skills, subagents, hooks and /code-review. Either Level 1 itself or your own use of Claude Code counts as the way you learned it.
2. **Install Claude Code and sign in.** The workshop is free, but you need a paid Claude plan to follow along. Any paid plan works, and if your company has one, use that.
3. **Add git and Node** to the laptop you will bring.
4. **Confirm your GitHub access.** The account must be able to add a GitHub Action to a repo.
5. **Run your first prompt** in Claude Code before the session starts.
6. **Choose one engineering project** that you would like to hand off to Claude Code.
7. **Decide which repo to use.** Work in your own where your company allows it. If it does not, use Anthropic's practice repo, which means that no company code is needed.
8. **Register** to save your spot. Anthropic then sends the link to join.